**`event_deltas[]` on a thread stream**

The `event_deltas[]` query parameter opts a Claude Managed Agents (beta) stream into live previews, meaning text delivered while the model is generating it. The session-level stream accepts it, and so does the stream of each thread in a multiagent session. Opening a subagent's thread stream with the parameter shows that subagent's text as it is produced:

```
GET /v1/sessions/{sid}/threads/{tid}/stream?event_deltas%5B%5D=agent.message
```

Here `{sid}` is the session id and `{tid}` is the thread id.